**Q: Checking my design: an OBF token can't be reused across different Zoom meetings the way a ZAK can. Correct?**

Correct. The Zoom plugin's bot-authentication reference (anthropics/knowledge-work-plugins) contrasts the two Meeting SDK credentials on scope and on attribution.

An OBF (On-Behalf-Of) token is valid for one specific meeting ID only, and it is tied to a specific user who is attending that meeting. The request that generates it takes a `meeting_id` parameter. A ZAK (Zoom Access Key) token works for any meeting and gives only generic authentication: it shows that the bot is authenticated as a Zoom user without attributing it to an attendee.